Mechanics at a tractor dealership see "Request failed" whenever their C# desktop tool cannot get a repair summary from Claude. The IT contractor wants the message to say whether the key is bad, access is refused or the model name is wrong.

Each client-error status from the Claude API has its own class in the Anthropic C# SDK:

| Status | Class |
|---|---|
| 400 | `AnthropicBadRequestException` |
| 401 | `AnthropicUnauthorizedException` |
| 403 | `AnthropicForbiddenException` |
| 404 | `AnthropicNotFoundException` |
| 422 | `AnthropicUnprocessableEntityException` |
| 429 | `AnthropicRateLimitException` |

The contractor writes separate `catch` clauses for 401 (invalid or missing API key), 403 (not allowed for this credential) and 404 (unknown endpoint, or a model not found or unavailable to the organization). All six classes also inherit from `Anthropic4xxException`, so a clause for that parent, placed after the specific ones, collects the remaining 4xx cases.